# Design note: workspace and credential settings for Claude platform clients in Go

**Context.** One Go service must be deployable against several platforms that offer Claude. This note records which settings the Anthropic Go SDK accepts from the environment for each platform, so that deployments can differ without code edits where possible.

**Clients built from a config value.**

- *Claude Models on Google Cloud (Anthropic managed).* The package is `github.com/anthropics/anthropic-sdk-go/v2/googlecloud` and the client is in beta. Construction is `googlecloud.NewClient(ctx, cfg)` with a `googlecloud.ClientConfig`. We set `ANTHROPIC_GOOGLE_CLOUD_WORKSPACE_ID` in the deployment; filling in `WorkspaceID` on the config is the other route.
- *Microsoft Foundry.* The package is `github.com/anthropics/anthropic-sdk-go/v2/foundry`. Its constructor, `foundry.NewClient(cfg)`, takes only a `foundry.ClientConfig`, with no context argument. The settings are `Resource` plus `APIKey`, or `ANTHROPIC_FOUNDRY_RESOURCE` plus `ANTHROPIC_FOUNDRY_API_KEY` in the environment. A deployment that authenticates with Microsoft Entra ID sets `AzureADTokenProvider` on the config instead of `APIKey`.

**Settings passed as arguments.** Claude Models on Google Cloud (Google managed) uses a different package, `github.com/anthropics/anthropic-sdk-go/v2/vertex`. Region and project are function arguments: `vertex.WithGoogleAuth(ctx, region, projectID)`, or `vertex.WithCredentials(ctx, region, projectID, creds)` when we supply the credentials ourselves. The similar product names make `vertex` and `googlecloud` easy to confuse, so each deployment file states who manages the offering.

**Import convention.** Should we add Claude Platform on AWS (beta), its package is always imported like this:

```go
import anthropicaws "github.com/anthropics/anthropic-sdk-go/v2/aws"
```

The alias prevents a clash with `github.com/aws/aws-sdk-go-v2/aws` in files that import both packages.